**Q: Our lab has one experiment with RNA and ATAC from the same cells, an older RNA-only run and an ATAC-only run. Can MultiVI integrate all three, and how should the gaps be represented?**

According to the MultiVI reference in the scvi-tools skill of Anthropic's bio-research plugin, MultiVI can integrate datasets that have only one modality alongside a full multiome dataset. Cells measured in both modalities are marked `'paired'` in the `modality` column of the MuData object's `obs`. RNA-only cells should have missing/NaN ATAC data, and ATAC-only cells should have missing/NaN RNA data. The reference states that MultiVI handles this automatically during training.

```python
mdata.obs['modality'] = 'paired'  # For cells with both
# For RNA-only cells, ATAC data should be missing/NaN
# For ATAC-only cells, RNA data should be missing/NaN
```